**Q: Added `docker` to `excludedCommands` in Claude Code. `docker ps` is still sandboxed. Why?**

A pattern with no wildcard is an exact match, so `docker` matches only `docker` with no arguments. Use a prefix such as `docker *` to cover calls with arguments:

```json
{
  "sandbox": {
    "excludedCommands": ["docker *"]
  }
}
```

`sandbox.excludedCommands` names the commands Claude Code runs outside the Bash sandbox. Each entry uses the same syntax as the content of a `Bash(...)` permission rule, which gives you three forms: an exact command, a prefix, or a wildcard pattern. Some call shapes stay sandboxed even when a pattern matches, and a command that does get excluded can run with your full access to files, credentials, and hosts.